**The dashboard in my eval tool says 43% cheaper, and my own calculation from Claude API cache billing says roughly 40%. Which one is broken?**

Probably neither. An eval harness keeps its own token ledger, and that ledger may count cache reads and writes differently from the Claude API, which bills cached tokens using exact counts from the cache breakpoints. One measured migration on a frontier-hard eval showed this gap: the winning configuration read -43% against the old-model baseline on the harness ledger, and about -40% after both arms were re-priced the way the API bills. Each figure is a fair comparison, because the baseline and the winner were costed on the same basis each time. State which basis you used when you quote a number.